**Switched back to Sonnet 5.6 after an automatic model change and got bounced again. Am I stuck?**

No. After an automatic switch, the model picker lets you return to Claude Sonnet 5.6 or Sonnet 5.5 at any time. The catch is that if your original request is still part of the conversation, the same safeguards may flag it and send the chat to the fallback model, the other Sonnet model that re-runs flagged requests, a second time. Editing your previous message before you retry often helps.

The fallback model isn't guaranteed to answer either, since it has its own safety systems. Should it block the request too, edit your message and retry.